Collaborate or Layers APIs can be absent from a Zoom App for either of two reasons: host privileges, or a mismatch of client or version. The Zoom plugin for Claude suggests testing as the meeting host where that is required, confirming in the Zoom Marketplace that the needed features are turned on, and reading two values from the Zoom Apps SDK's `config()` result. One is `clientVersion`. The other is `unsupportedApis`, and an API the app needs appearing there means the user runs an old Zoom client and must update.